Looking into dbt models from Claude, including their details, parents, children, health and performance, is the subject of eight tools. Five of them share a prefix: `get_model_details`, `get_model_parents`, `get_model_children`, `get_model_health` and `get_model_performance`. The other three are `get_all_models`, `get_mart_models` and `get_related_models`. They are part of the dbt plugin that the Claude marketplace lists for exploring, querying and building with dbt projects.